`npm init -y` opens the setup of the Claude API TypeScript quickstart, followed by `npm pkg set type=module`. The Anthropic TypeScript SDK is installed after those two:

```bash
npm init -y
npm pkg set type=module
npm install @anthropic-ai/sdk
```

The program itself is `quickstart.ts`. Its first line is `import Anthropic from "@anthropic-ai/sdk"`, and its request is made with `await client.messages.create(...)` at the top level of the file, with no wrapper function around the call.